Kwame runs agent workloads on two clouds and tried to save time by copying his GKE settings file to EKS, changing only `platform: gke` to `platform: eks`. Helm stopped before touching the cluster.

The `cma-sandboxes` Helm chart for self-hosted Claude Managed Agents sandboxes refuses GKE-only settings on any other platform. Those are `gke.dns: cloudDns` or `gke.dns: nodeLocalCache`, a named `gke.sandboxAPIVersion` (`v1alpha1` or `v1beta1`), and `egress.mode: fqdnGke`. Kwame removes them from the EKS file.

Copying in the other direction has its own trap: on `gke` the chart refuses a `sandbox.warmPoolSize` above 0, because that platform keeps no warm pool of ready pods. The chart also refuses `gke.dns: nodeLocalCache` unless `gke.kubeDnsUpstreamIP` is set alongside it. In each case Helm's message names the setting to fix.